# Why `/feedback` is missing from a Code session

If users of Claude Desktop on third-party (3P), version 20.3155.0 or later, find neither the `/feedback` command nor **Send feedback** in their Code sessions, check the key for non-essential telemetry (product analytics). Setting `disableNonessentialTelemetry` to `true` takes both away. Where **Send feedback** is available, its report is saved as a file, and the app doesn't send it to Anthropic.